**So I was going to paste our system prompt into a model, ask for test inputs and call it a day. A colleague winced. What am I missing?**

You are missing an anchor. Synthesizing eval inputs for a Claude app starts with reading the system prompt, the tool descriptions and any docs or tests, but it shouldn't be done cold. First collect three to five real examples from the developer, plus one sentence on what makes a case hard in this domain. Then generate variations of those examples.

Inputs invented from the prompt alone come out simplistic, and steering them afterwards costs more than writing cases would have. Even when done properly, synthesis is the lowest-fidelity source of eval inputs.